Beyond data science and plotting, Python code that Claude runs on Anthropic's infrastructure may need math support or general helpers. Four utilities are ready to use: sqlite3, pytz, python-dateutil and tqdm. Math work can draw on mpmath and sympy. These six libraries ship pre-installed with the code execution tool in the Claude API, whose offline container does not allow installing others at runtime.